Claude Haiku 5.5 has no fallback models, so retries for it belong in your client, with the `fallbacks` field left out of the request. The same holds for any other model without fallback models on the Claude API. Listing some anyway under the server-side fallback beta gets a 400 `invalid_request_error` with the message "'{model}' does not support the `fallbacks` parameter."